An app that displays thinking should expect changes once a fallback model answers a refused Claude API request. Earlier thinking blocks that the new model can't read are left out when it responds. In one pairing, thinking switches off: Claude Sonnet 5, taking over a Claude Sonnet 5.5 request through the server-side fallback beta, runs with `thinking: {"type": "disabled"}` and produces no thinking text. That applies when the request's thinking type is `between_tools`, a type that an entry in the `fallbacks` list can't set.